After an acquisition, a startup is closing its Claude organization while its three Slack workspaces stay open for a few more months. Elena, writing the shutdown checklist, has a single line for Claude and wonders if Slack needs its own.

It does. Deleting the Claude organization deletes all data from Claude Tag, the product that runs Claude in Slack, for every paired workspace, and Claude stops responding. The Slack app isn't uninstalled by this, however. Its installation credential, the token the app uses to read and post in a workspace, remains until the app is uninstalled. Elena should add a step to uninstall the Claude app in Slack from each of the three workspaces.

One exception belongs on the checklist too: some records about a self-hosted Agent Proxy, which Claude's outbound requests can pass through, have no set expiry.